Felix writes control software in a niche language that has a working language server, the program his editor uses for errors and go-to-definition. He searched Anthropic's official plugin marketplace for something matching and came up empty, so he has been pasting compiler output into Claude Code.

A language without an official code intelligence plugin can still be connected. Felix writes a plugin of his own containing an `.lsp.json` file. That file names the command that starts the server and the file extensions the server handles.

He then has two ways to load it. The `--plugin-dir` option loads the plugin directly, or he can publish it to a marketplace. With the server running in a terminal session, Claude receives diagnostics after its edits and can look up symbols. Cloud sessions don't start plugin language servers, so his plugin won't provide these there.